The `model` field of a Claude apps gateway `pricing.overrides` row, in `gateway.yaml`, decides which requests get that row's contracted rates. It accepts two kinds of value. A built-in ID such as `claude-sonnet-4-6` covers every dated form, regional Amazon Bedrock form, or Google Cloud's Agent Platform form that the spend meter prices as that model. Any other string, such as an alias or an inference-profile ARN, matches the ID the client sent or the string sent upstream, case-insensitively.